The move-to-a-new-range procedure for a Claude IP allowlist, managed with the Admin API (beta), keeps both ranges listed until the work is finished. First, add the new range beside the old one. Second, wait about 15 minutes and confirm that the apps and traffic you're moving work from the new range. Third, move the traffic. Fourth, remove the old range with a request sent from an address that stays on the list. Don't test with the IP allowlist endpoints themselves, since they follow a change within seconds.